A technician handed a ranked list of failure causes should be able to check it against earlier repairs. For that reason each cause comes with real work order numbers and their close-out notes in the output of breakdown-diagnosis, a Claude for Manufacturing skill. Its rule for unsupported causes is: "A candidate with no citation is a guess and is labelled as one." Such a candidate is not omitted, because an experienced hunch has value, but it is marked as reasoning and not presented as evidence.